Three essays sent to Claude for grading in one batch can come back with the third essay's result first. The Message Batches API makes no promise to keep submission order, so Java code that assumes the second result belongs to the second essay can record a grade against the wrong essay. The fix is a lookup table keyed by ID: give each request a name with `.customId(...)` on `BatchCreateParams.Request.builder()`, then store every result under `response.customId()`. Below, `results` is the Anthropic Java SDK's `StreamResponse<MessageBatchIndividualResponse>` for the batch.

```java
Map<String, MessageBatchIndividualResponse> byId = new HashMap<>();
results.stream().forEach(response -> byId.put(response.customId(), response));
MessageBatchIndividualResponse second = byId.get("essay-2");
```